**I'm a rightsholder, and my concern with Anthropic falls under the EU AI Act Code of Practice. Should I just use the regular copyright infringement form?**

Anthropic has a dedicated form for that. Rightsholders with concerns under the EU AI Act Code of Practice are directed to Anthropic's Code of Practice complaints form, which is on Anthropic's EU point of contact page. The copyright infringement notice process, by form or by mail to Anthropic's Legal / Copyright Agent, is for reporting that someone using Claude is infringing your copyright. For a Code of Practice concern, go to the EU point of contact page and use the complaints form there.